Letting Claude reason before it replies does not by itself take a request outside zero data retention, often shortened to ZDR. The eligibility is qualified, because Covered Models are subject to restrictions. In terms of endpoints, the statement applies to `/v1/messages` when it is used with `thinking`. The feature in question is thinking, and its ZDR status reads "Eligible (restrictions apply to Covered Models)."